A game studio's IT lead connected the studio's bug tracker to claude.ai and had the installation credential cancelled afterwards. He marked the cleanup ticket done, assuming that anything the credential had added went away with it.

One check is still missing. On a Claude Enterprise MCP tunnel, which carries requests to internal MCP servers, a setup token lets its holder add a certificate authority (CA) that the tunnel trusts. An Owner revokes the token under **Setup tokens** on the tunnel's page in claude.ai. Revocation does not remove a CA that the token already added.

The IT lead therefore prints the CA fingerprint of each install of the tunnel and hands the fingerprints over. The Owner compares them with **Certificates** on the same page. Revoking and comparing are done once for each setup token, so two tokens mean two rounds.